**Reviewing cloud scheduled tasks once Scheduled tasks is on**

When the **Scheduled tasks** toggle is on in a Claude Enterprise organization with the unified HIPAA configuration, administrators should ask developers right away to review their cloud scheduled tasks and to pause or delete any they no longer want. The request goes to developers because each one sees only their own tasks. The tasks are visible only while the toggle is on. On the web, showing the task list additionally requires the Claude Code **Cloud sessions** toggle to be on.